**Q: What are the steps lead-finder goes through to work out who my best customers are?**

The lead-finder skill in Anthropic's Small Business plugin follows a five-step method to derive an Ideal Customer Profile, meaning a description of what the best paying customers share:

1. Pull every customer with revenue attached.
2. Rank them by value, not by revenue alone.
3. Split out the top quartile and the bottom quartile, which are the top 25% and bottom 25%.
4. Find what separates those two groups.
5. State the profile in the owner's language.

Each step feeds the next: the value ranking decides who lands in each quartile, and only the dimensions on which the two quartiles differ make it into the written profile.